**Claude checked its tool choice and parameters before calling**

Before requesting a division, Claude wrote out two checks: whether the calculator suited the question and whether its required `expression` parameter was available. This was recorded in "Using a calculator tool with Claude", a Python recipe in the Claude Cookbook from April 3, 2024 whose model setting is `claude-opus-4-1`. Claude's words included "Since all the required information has been provided, we can proceed with calling the calculator function." That reasoning sat in the response's first content block, of type `text`, enclosed in `<thinking>` tags.